**There are several agents in Anthropic's PR Review Toolkit and I'm lost on the order. Is there a suggested sequence from writing code to opening the PR?**

The plugin's README lays out a recommended workflow in six steps:

1. Write code, then run code-reviewer, the general review agent.
2. Fix the issues, then run silent-failure-hunter if error handling is involved.
3. Add tests, then run pr-test-analyzer to examine coverage.
4. Write documentation, then run comment-analyzer to check the comments.
5. Once review passes, run code-simplifier for polish.
6. Create the pull request.

Only the second step's agent carries a condition: silent-failure-hunter applies when the work includes error handling.